One duplication mistake is loud and the other is silent when email is being configured for self-hosted Claude Managed Agents. The loud one keeps the server from starting, and its cause is a second `console` section in the settings file; `url` belongs in the existing one. The silent one happens on Kubernetes, where Helm retains just the last of two same-named blocks without reporting an error. Avoid it by placing the settings in your existing `server` block, under `config`.